# Lecture notes: reusing the custom tool loop to reach MCP

Claude Managed Agents, a beta feature on the Claude API and Claude Platform on AWS, has a simple contract for custom tools: the agent asks for a call, and the developer's code answers it. Wrapping an MCP (Model Context Protocol) server builds on that contract instead of adding a new one.

Start with the alternative. The MCP connector opens its connection from Anthropic's side, so the server must offer an HTTP endpoint that Anthropic can reach, either directly or through an MCP tunnel. A server visible only inside a company network offers no such endpoint. For that server, the developer declares its tools as custom tools and lets the self-hosted worker, the process running in the developer's own sandbox, act as the MCP client. Nothing outside the network has to connect inward to the server.

The model calls such a tool exactly as it calls any other custom tool:

1. An `agent.custom_tool_use` event announces the call.
2. If the call is allowed, the worker relays it to the server over an MCP session that it already holds open.
3. The server's response returns to the agent as a `user.custom_tool_result`.

The connection stays local, but some data does not. Anthropic receives the tool definitions declared on the agent, the input of every call, and whatever result the worker posts.

The serving half depends on `EnvironmentWorker`, which ships in the Python, TypeScript and Go SDKs and no others. TypeScript code converts the server's tools with `mcpTools()` and registers them next to the built-in toolset from `betaAgentToolset20260401()`. The Go equivalents are `mcp.NewBetaTools()` and `agenttoolset.BetaAgentToolset20260401()`.